The Activity Feed of the Compliance API accepts a different credential for each kind of organization:

* Claude Enterprise organizations read it with a Compliance Access Key.
* Standalone Claude Console organizations on the Claude API read it with a Console Admin API key.
* Claude Platform on AWS organizations use AWS credentials, and the calling principal needs the `ListComplianceActivities` IAM action.
* Claude Models on Google Cloud (Anthropic managed) organizations use Google Cloud credentials.